**Do session-wide hooks still run when Claude Code delegates to a subagent?**

Delegating work to a subagent in Claude Code doesn't take its tool calls outside your tool event hooks. A hook configured in `settings.json` treats a subagent's call just as it treats one from the main conversation. Three origins are covered: settings files, managed policy settings and plugins. The hooks in question are those on tool events, such as `PreToolUse` (before a tool runs) and `PostToolUse` (after it runs).